**Q: PR review checklist: CLAUDE.md or skill?**

Make it a skill. In Claude Code, a skill is a set of instructions that loads on demand, when Claude matches your request to it. Your pull request review checklist doesn't need to be in context while you are writing new code. As a skill, it activates when you ask for a review, which is the moment it becomes useful.

Placing the checklist in CLAUDE.md would load it into every conversation, because that file always loads. CLAUDE.md is better reserved for standards that apply all the time, such as coding style.